`anthropic.BetaManagedAgentsSessionStatusIdleEvent` signals that a Claude Managed Agents session has gone idle, but in a Go SDK (beta) stream loop it is not always the cue to stop. Inspect `event.StopReason.Type` first. The value `requires_action` means that the session is waiting on you, so streaming must continue. Any other value lets the loop end.

```go
events:
for stream.Next() {
    switch event := stream.Current().AsAny().(type) {
    case anthropic.BetaManagedAgentsSessionStatusIdleEvent:
        if event.StopReason.Type != "requires_action" {
            break events
        }
    }
}
```